**Reference: where the list lives, industry by industry**

When Apollo is not connected, the lead-finder skill in Anthropic's Small Business plugin has Claude find look-alike companies through web research. Its sourcing guide pairs seven industries with the places where their companies are listed.

- **Trades and construction:** contractor license databases, permit filings and builder association rosters.
- **Healthcare:** state provider directories, practice association lists and facility licensing records.
- **Restaurants and retail:** health inspection databases, delivery platform listings, and mall and district directories.
- **Professional services:** bar and CPA association directories, along with industry award lists.
- **Manufacturing:** supplier directories, trade show exhibitor lists and industry registries.
- **Nonprofits:** grantmaker databases, state charity registries and foundation 990 filings.
- **Property management:** property records, apartment association rosters and listing sites.

Some kinds of record recur across these entries. Association listings appear for trades, healthcare, professional services and property management. Licensing records appear for trades and healthcare, and registries appear for both manufacturing and nonprofits.

One entry receives extra emphasis in the guide, which states: "Permit and license filings are the most underrated source for trades." Three reasons support that claim. The filings are public, they are dated, and a filing is itself a buying signal. A contractor found through a permit filing therefore arrives with both a date and a signal attached.